# How to do more from the keyboard in Claude Code

These steps use keyboard features from January 2026 releases of Claude Code. Check the installed version with `claude --version` before trying them.

1. **Define your own shortcuts.** Run `/keybindings` to get started. Customizable keyboard shortcuts arrived in version 2.1.18 on January 23, 2026, with keybindings configurable per context and support for chord sequences.

2. **Complete a shell command from history.** Enter bash mode with `!`, type the beginning of a command, and press Tab. Version 2.1.14 (January 20, 2026) added this history-based autocomplete, which draws its completions from your bash command history. For example, typing this partial command and pressing Tab completes it from commands you ran before:

   ```text
   !git lo
   ```

3. **Write a long answer in an editor.** When Claude Code asks a question through AskUserQuestion and you choose the "Other" input field, press Ctrl+G. External editor support for that field was added in version 2.1.9 on January 16, 2026, the release that also began attributing session URLs on commits and PRs created from web sessions.

4. **Copy the login link.** If the browser doesn't open automatically during login, press `c` to copy the OAuth URL. That shortcut dates from version 2.1.10 (January 17, 2026).

Only the first step involves configuration: `/keybindings` is where shortcuts are personalized, while Tab in bash mode, Ctrl+G and `c` each belong to the situation described in their step.